A self-hosted runner pool is not an Anthropic-managed environment, yet a Claude Tag session started in Slack and run on one still comes from the Compliance API's remote session endpoints. The same endpoints return Claude Tag sessions that run in Anthropic's managed cloud environments. A Claude Enterprise reviewer, keeping in mind that this coverage is in beta, can spot either kind by the product identifier `product_surface` being `claude_tag`.